Reviewing a pull request for a Claude API application calls for three questions about cost. Does it add a value to the system prompt that varies between requests? Does it alter earlier messages in the conversation history? Can the tool list now come out differently from one request to the next? A yes to any of them means the prompt's bytes may change inside the prefix, and Claude prompt caching matches only an identical prefix. These are common causes of a caching regression, in which caching that used to work starts missing without any error.